**Roughly 95,000, then 88,200, then 81,000**

Those are the points where the countdown stops after each of three requests in a sample repository audit from Anthropic. The opening request spends 5,000 tokens. The second spends 6,800, made up of a 2,800-token tool result and 4,000 generated tokens. The last spends 7,200, from a 1,200-token tool result and a 6,000-token report. The starting point is `task_budget: {type: "tokens", total: 100000}`, used with a single `bash` tool. Task budgets are an advisory Claude API feature in beta, enabled by `task-budgets-2026-03-13`.